**What should I send Anthropic to identify a specific request, and how do I get it in Java?**

*One of my calls behaved oddly and I'd like to report it. I'm using the Anthropic Java SDK, but I don't know what identifies the call.*

Include the request ID, which is the value of the `request-id` response header. To read it, make the call as a raw response by adding `withRawResponse()`. You get an `HttpResponseFor<Message>`, from `com.anthropic.core.http`, and its `requestId()` method returns an `Optional<String>`.

```java
import com.anthropic.core.http.HttpResponseFor;
import com.anthropic.models.messages.Message;
import java.util.Optional;

HttpResponseFor<Message> message = client.messages().withRawResponse().create(params);

Optional<String> requestId = message.requestId();
```

Here `client` is your `AnthropicClient` and `params` is the `MessageCreateParams` for the request.